# Live dashboard or offered page: the two outputs of Claude for Manufacturing

A command-center page is the Sales, Quality, Operations or Supply Chain page that a run of the Claude for Manufacturing plugin feeds. The plugin's shared file `command-center.md` allows two kinds, and a skill always knows which one it produced.

| | Live dashboard | Offered page |
|---|---|---|
| Used for | Operations and Quality | Sales and Supply Chain, plus Operations or Quality when the dashboard could not be published that run |
| Where it appears | The user's Claude artifact store | The conversation, as an artifact |
| On later runs | Updated in place at the same URL, per `live-dashboard.md` | Written as a replacement for the last one, same sections in the same order |
| Who places it | The plugin publishes it | The user places it |
| Closing line | Published: name and URL | Offered: a placement line such as "save it over yesterday's" |

The fixed section order of an offered page lets a person put it where the previous version lived and read the change at a glance. A dashboard can be published despite the plugin's read-only default for Microsoft 365, because the artifact store belongs to the user's own Claude account and is neither M365 nor a system of record.

The verb depends on the result. A skill may say "updated" only when the publish call returned a URL in that same run. In any other case it says the page was offered, since a plant person who believes a false "updated" stops checking. A page that should have been a dashboard and was not adds "The dashboard was not updated: [reason]." That fallback never stalls the run and never offers to publish later.

A dashboard stays private until the user shares it. No skill shares it or says it is shared.